Giving an organization member the `user` role from a shell takes the member's ID in the URL, three headers (content type, API version and bearer authorization) and a JSON body with one field:

```bash
curl https://api.anthropic.com/v1/organizations/users/$USER_ID \
    -H 'Content-Type: application/json' \
    -H 'anthropic-version: 2026-10-21' \
    -H "Authorization: Bearer $ANTHROPIC_API_KEY" \
    -d '{"role": "user"}'
```

Here `$USER_ID` holds the User's ID and `$ANTHROPIC_API_KEY` holds the credential. This curl request calls the Claude API's beta Update User endpoint.